Wei is writing unit tests for a service that monitors bulk Claude jobs. He wants a realistic fake reply so that his tests run offline. The Claude API's Retrieve a Message Batch endpoint (`GET /v1/messages/batches/{message_batch_id}`, beta reference) returns a `BetaMessageBatch` object, and its example 200 response is a good model for a fixture. It has ten top-level fields, with `type` equal to `"message_batch"`:

```json
{
  "id": "msgbatch_013Zva2CMHLNnXjNJJKqJ2EF",
  "archived_at": "2024-08-20T18:37:24.100435Z",
  "cancel_initiated_at": "2024-08-20T18:37:24.100435Z",
  "created_at": "2024-08-20T18:37:24.100435Z",
  "ended_at": "2024-08-20T18:37:24.100435Z",
  "expires_at": "2024-08-20T18:37:24.100435Z",
  "processing_status": "in_progress",
  "request_counts": {
    "canceled": 10,
    "errored": 30,
    "expired": 10,
    "processing": 100,
    "succeeded": 50
  },
  "results_url": "https://api.anthropic.com/v1/messages/batches/msgbatch_013Zva2CMHLNnXjNJJKqJ2EF/results",
  "type": "message_batch"
}
```

Five of the fields are timestamps ending in `_at`. The others are `id`, `processing_status`, `request_counts`, `results_url` and `type`.